**Q: I'm building a bootstrap server for Claude Desktop. What request does the app send, and does my route have to be `/user/bootstrap`?**

The route is up to you. A bootstrap server is the HTTPS endpoint you host that returns each user's configuration as JSON, and Claude Desktop sends a `GET` to whatever URL you set in `bootstrapUrl`. No particular path is required. A typical request looks like this:

```http
GET /user/bootstrap HTTP/1.1
Host: YOUR_BOOTSTRAP_HOST
Authorization: Bearer eyJhbGciOiJSUzI1NiIs...
If-None-Match: "abc123"
```

`If-None-Match` appears only when the app has a cached response. In request-headers mode, where `bootstrapHeaders` or `bootstrapHeadersHelper` authenticates the fetch without a per-user sign-in, the `Authorization` line is whatever your configured headers supply.